**A first Zoom meeting one hour from now, in Los Angeles time**

When no start time is given, the Zoom plugin's provisioning example schedules a new user's meeting 3600000 ms, or one hour, ahead and formats that time as an ISO string:

```javascript
new Date(Date.now() + 3600000).toISOString()
```

A missing timezone turns into 'America/Los_Angeles', and a missing duration turns into 60. Without a topic, the title is built from the user's first name, so a user named John gets "John's Meeting". These fallbacks come from `provisionUserWithMeeting`, the chained user-and-meeting function in the Zoom plugin of Anthropic's knowledge-work-plugins repository.